**I call a lot of skills in one long Claude Code session. When the conversation gets compacted, do they all stick around?**

Not necessarily. Compaction is the point where Claude Code condenses a long conversation, and at that moment it re-injects the skills you have already invoked. The re-injection is capped by a single total budget that all invoked skills share. If you have invoked many skills over the session and they exceed that shared budget, the oldest ones are the first to drop. A skill you invoked early in a long, skill-heavy session is therefore the most likely to be missing after compaction, while the ones you invoked recently are more likely to be kept.